**Question:** Where's the form for submitting to Claude Marketplace? I've looked around claude.com/marketplace and can't find one.

**Answer:** You won't find one, because Claude Marketplace has no submission process of its own. The site at claude.com/marketplace is where you browse plugins, connectors, partner products, and service partners. A developer who wants a plugin or MCP connector listed submits it to Anthropic's directory instead, which is the catalog at claude.ai/directory that people browse inside Claude. Submissions go through the developer portal at claude.ai/directory/manage and require a paid Claude plan.